# The life of `ca.key` under the "Your own CA" option

This option lets a Claude Enterprise MCP tunnel on Docker Compose get its proxy certificate from a certificate authority (CA) that you create. The CA's private key passes through four stages.

**Creation.** The key is generated in a new, empty directory and serves this tunnel alone. Your company CA is never a substitute, since read access to `data/` (or to the namespace's Secrets on Kubernetes) exposes the key.

```bash
(umask 077; openssl req -x509 -newkey ec -pkeyopt ec_paramgen_curve:secp384r1 \
  -pkeyopt ec_param_enc:named_curve -nodes -sha384 -days 1825 -keyout ca.key -out ca.crt \
  -config <(printf '%s\n' '[req]' prompt=no distinguished_name=dn x509_extensions=ca \
    '[dn]' 'CN=MCP Tunnel CA' '[ca]' basicConstraints=critical,CA:TRUE,pathlen:0 \
    keyUsage=critical,keyCertSign,cRLSign subjectKeyIdentifier=hash))
```

You then add the CA to the tunnel together with an Owner.

**Copying.** In `docker-compose.yaml`, the setup component's `--register-ca` line gives way to `--ca-dir=/data/own-ca`. From the deployment directory, both CA files go into that location and setup runs:

```bash
sudo install -d -m 0700 -o 65532 -g 65532 data/own-ca &&
  sudo install -m 0400 -o 65532 -g 65532 /path/to/ca.crt /path/to/ca.key data/own-ca/ &&
  docker compose run --rm -T setup
```

**Storage.** After setup, the original `ca.key` moves out of the creation directory and into your secrets manager. If you reused an existing CA, delete your working copy of the key instead. The file in `data/own-ca` remains in both cases because setup reads it.

**Replacement.** The CA is valid for 5 years. Replace it while more than 90 days remain.